**Q: I run user studies constantly. Do I have to re-explain my tagging scheme and interview guide to Claude Cowork every time?**

No. If you run studies regularly, create a project from your study folder, meaning the folder on your machine that holds the transcripts, discussion guide and participant roster and that you've given Claude access to in the Claude desktop app. With a project made from that folder, three things stay attached: your discussion guide, your taxonomy and memory. The folder is all you need to synthesize a set of transcripts in Claude Cowork, and the project is the added step recommended for researchers whose studies recur.